1,800+ endpoints is the figure that the Claude marketplace gives for the range of Twilio APIs across which Claude can look for an answer. For a question such as how to send an SMS message, Claude is said to locate the appropriate API along with its parameters and code samples. The claim appears in the marketplace listing for the Twilio plugin, at claude.com/marketplace/plugins/twilio.